**Replacing a home-made job queue**

To compare subcontractor bids, a construction firm's developer built a queue with three stages: extract prices, flag missing items, rank the offers. The queue, its workers and its merge step all need maintenance.

A dynamic workflow in Claude Managed Agents (beta) has this shape already. The agent writes the workflow, a program that runs many agents in phases and combines what they return. The server executes that program in the background as one workflow run.

The agents come from either of two places: the workflow defines them, or it picks them from a list that you give in `workflows.predefined_agents`. For visibility, you follow the run by its phases and can read each of its threads, so an odd ranking can be traced to the agent behind it.

Workflows are enabled by default under the `multiagent_20261001` type, which Amazon Bedrock does not offer.